**Deciding who must approve a pull request**

A team that wants to control how many people sign off on a change, and under which conditions Claude can give an approval, writes those requirements as rules. Each rule ties a requirement, such as a number of approvers, to the files listed under `paths`, so a pull request that changes those files has to meet it. Claude Approvals reads this list of rules from its policy file, which is named `.claude/approvals.yml`.